**The resumption error that returns HTTP 529**

Five resumption errors are listed for the Claude API beta Messages endpoint, and four of them use HTTP 400. The exception uses HTTP 529 and covers a temporary condition in which the server is unable to check `resumption.token`, the token from a paused response. That token remains usable after this error, so the documented response is to resend the identical request. The code for this temporary failure is `resumption_token_check_unavailable`.